`projectKey` (Python `project_key`) is the part of a Claude Agent SDK `SessionKey` that encodes the working directory of a run. A `SessionKey` is how transcripts are addressed in a `SessionStore`, the adapter that mirrors sessions to external storage. The consequence is a rule for resuming: when you resume or continue a session from the store, run from a working directory that matches the one the original run used. In the TypeScript SDK v0.3.234 or later, `CLAUDE_CODE_PROJECT_DIR_NAME` offers a way to key entries by a name instead.